A developer on a meeting-summary product deliberately changed a conversation's system prompt, resent it to Claude Sonnet 5.5, and got a successful response. He proposes deleting the error handler, since his experiment went through.

The handler should stay. His change made a thinking block fail the Claude API's prefix check, which compares `system`, `tools`, and earlier messages with what the block recorded. On Claude Sonnet 5.5, a failure can bring a 400 error or no error. A test result describes that single request and guarantees nothing for later ones.

With `prefix_mismatch_behavior` unset, his code needs to catch the 400 error and also watch for `thinking_mismatch_allowed` entries in `input_transformations`, the array added by the beta header `thinking-binding-controls-2026-08-01`. For one consistent result, he can set `thinking.block_binding.prefix_mismatch_behavior` to `"error"` on every request. He can also go append-only: return assistant turns unchanged, keep `system` and `tools` fixed, and add updates as new messages at the end.